If the runs of a Managed Agents agent carry no customer-named principal, the Claude API reports the Anthropic-managed service account, written `{"type": "service_account"}`. If the principal is an AWS IAM role, the response has `type: "aws_role"` and gives the ARN in `role_arn`. Either value sits in the agent object's `execution_identity` field, which is never absent, so a client can branch directly on its `type`. The agent object comes from Create Agent (`POST /v1/agents`), which is in beta and requires `managed-agents-2026-04-01` in the `anthropic-beta` header.